**Q: Shortest path to a working Claude Managed Agents demo? Just give me the order.**

Agent, environment, session, stream. That sequence is the minimal end-to-end code path for Claude Managed Agents:

1. The agent comes first.
2. The environment is next.
3. The session follows those two.
4. The stream is the last step, where you read the events.

Vaults belong to the overall architecture as well, but they don't appear in this minimal path. The Quickstart page of the Managed Agents docs on platform.claude.com shows the code for all four steps. Once the demo runs, the Events and Streaming page covers event types, stream-first ordering, and reconnecting with deduplication.